**Q: I benchmark specific models and want my self-hosted Claude Managed Agents server to use only the model each agent names. How do I prevent substitutions?**

Set `inference.model_fallback` to `false` and apply the change. With the `anthropic` inference provider, the server otherwise requests server-side fallback by default (except for agents that pin a region), which lets another Claude model answer a request that a safety classifier declined.

Once fallback is off, a declined request ends the turn with a refusal. Every provider other than `anthropic` already behaves that way.

Keep a note for future migrations: `anthropic` is the only provider that accepts `inference.model_fallback`. Delete the setting before moving to `bedrock`, `vertex`, `foundry`, or `gateway`.